Code that inspects HTTP details handed back by the Anthropic client sees the same attributes after upgrading to `anthropic` Python SDK 1.x, although the classes now come from a different package. This covers the response on an `APIStatusError` (`.response`), the request on an `APIConnectionError` (`.request`), the `.url`, `.headers` and `.http_response` of raw or streaming responses, and the `request` / `response` values that `http_client` event hooks receive. All of them are now types from `httpx2`, the API-compatible fork of `httpx`.